**Q: I believe the 1M token context window was always Sonnet-only. Did Opus ever get it?**

Yes. On February 5, 2026, the 1M token context window became available in beta for Claude Opus 4.6, joining Claude Sonnet 4.5 and Claude Sonnet 4, which already had the beta. At that time, long context pricing applied to requests exceeding 200k input tokens. Claude Sonnet 4.6 supported the 1M window too, also in beta, when it launched on February 17, 2026. The terms changed afterward: on March 13, 2026 the window left beta for Claude Opus 4.6 and Claude Sonnet 4.6, at standard pricing and with no beta header. The beta for Claude Sonnet 4.5 and Claude Sonnet 4 was scheduled for retirement on April 30, 2026.